A QA lead named Viktor has testers who open HTML reports on a shared server through Claude Desktop. One tester clicked a file to read its markup, and the page's code ran immediately. Viktor's stopgap is a note asking people not to open unfamiliar HTML files.

In Claude Desktop 19.56994.0 or later, most HTML files open as a preview by default, so a page's scripts run as soon as the user opens the file. An administrator can keep HTML previews in SSH remote sessions from running the scripts in the previewed file by setting this key on the device, in Claude Code managed settings:

```json
{
  "disableRemotePreviewScripts": true
}
```

New Claude Code managed settings can replace Claude Desktop's policy, including the sandbox, so Viktor's administrator should follow Anthropic's procedure for adding a key to Claude Code managed settings.